A downloadable Excel workbook is what a model request produces in one financial plugin from the Claude marketplace. A user might type the listing's own example, "build a 3-statement model for NVDA," and the workbook comes together with figures that carry their sources. Sourced figures plus Excel files for model requests are the output of the Kepler plugin, used through a connected Kepler account.